Better results at retrieving details from long contexts, interpreting images, operating a computer and carrying out research over many steps came at no increase in per-token cost over Claude Fable 5. The same successor also improved at agentic coding that runs for a long time and at working with slides, spreadsheets and documents. That release, in the same tier as Claude Fable 5, is Claude Fable 5.1 (`claude-fable-5-1`).